**For `supplier: azure` on self-hosted Claude Managed Agents, can the scope be any Azure resource our identity can reach? A broad one would be convenient.**

Name only the gateway's own app registration. A token for another resource would let whoever runs the gateway act as the server there.

The `azure` supplier is for a model gateway that checks Microsoft Entra ID tokens against its own registration. Replace the `credentials` block in the server's settings file with this one:

```yaml
inference:
  credentials:
    supplier: azure
    azure: { scope: "api://11111111-2222-3333-4444-555555555555/.default" }
```

Build `scope` from the application ID URI or the application ID of the gateway's app registration, followed by `/.default`. The ID shown is a placeholder, so substitute your gateway's value.